An accounting tool on Claude Opus 4.5 does two jobs: labelling a single expense, and reconciling a tangled quarter of transfers. Both currently get the same large reasoning allowance, and the labels feel slow.

The allowance is `budget_tokens`, the value set with extended thinking (`thinking.type: "enabled"`), a deprecated Messages API setting for earlier Claude models. Because it is set per request, each job can have its own. A good starting point for short tasks such as labelling is near 1,024 tokens. Complex tasks such as reconciliation should begin at 16,000 or higher. From there, the developer adjusts according to results.

More budget permits more reasoning, but the gains shrink and latency rises. Whatever the choice, `max_tokens` must remain larger than the budget.